Which blank notes deserve a second try? A weather-data company's developer is designing the retry queue for a service that reads Claude Enterprise security results, and the first draft requeues any response whose sign-off notes are missing.

The Compliance API Security posture schema separates two cases through `comments_status`:

- `requires_organization_key`: the API key was not created in the organization, as with a key for the parent organization. Every `comment` is `null`, and repeating the request changes nothing, so it does not belong in the queue.
- `unavailable`: comments could not be read for that response. A later request might succeed, but some causes last until the customer acts, so retries should not run without limit.

These are the schema's definitions. The endpoint `GET /v1/compliance/organizations/{organization_id}/security_posture` returns no comments at all, and its `comments_status` is `not_enabled` or `not_permitted`, so the queue should not expect comment text to appear.